Moving to a Claude plan that lacks widgets affects both a Claude-made iPhone or iPad widget and any scheduled task that feeds it. Where the new plan includes scheduled tasks, the person should go to Scheduled and delete the widget's task. Where it doesn't include them, the task stays saved without running. The widget itself, part of a beta limited to the Pro, Max, and Ultra plans, changes when the Claude app is next opened and reads "This widget isn't available for this account."